A sidecar script in a fantasy-sports recap generator requests a cluster token, saves it to a file and sleeps until it is time to fetch another. It crashes often enough that the maintainer wants it gone.

Kubernetes can do this work for Claude API Workload Identity Federation (WIF). A `projected` volume with a `serviceAccountToken` source writes a fresh JWT to the mount path and rotates it before `expirationSeconds` elapses:

```yaml
volumes:
  - name: anthropic-token
    projected:
      sources:
        - serviceAccountToken:
            audience: https://api.anthropic.com
            expirationSeconds: 600
            path: token
```

The container mounts it read-only:

```yaml
volumeMounts:
  - name: anthropic-token
    mountPath: /var/run/secrets/anthropic.com
    readOnly: true
```

The token then sits at `/var/run/secrets/anthropic.com/token`. The audience and lifetime must be the ones the federation rule expects; that rule is the Claude Console resource that decides which tokens map to an Anthropic service account.